**Template: request to the network team for a fully inspected MCP tunnel**

Adapt this message when a forward proxy that intercepts TLS will inspect all connections of a Claude Enterprise MCP tunnel stack.

> Hello,
>
> We are deploying an MCP tunnel stack. Only its connections to Anthropic will use the forward proxy, and we ask you to allow them. We would need that from any forward proxy, intercepting or not. The tunnel client connects to `elm.relay.anthropic.com` and `maple.relay.anthropic.com`, and the setup component connects to `api.anthropic.com`, all on 443 TCP.
>
> We could have exempted the tunnel client from interception, but we chose to inspect everything. We accept the consequence: the proxy can read both the connect token and the setup token, and it can send its own requests to our MCP servers.
>
> For the two relay hostnames, please:
> - allow the WebSocket upgrade over HTTP/1.1;
> - pass `Authorization` and all `X-Relay-*` headers unchanged;
> - permit binary messages of up to 128 KiB;
> - forward every binary message, ping and pong with no added delay;
> - set no time or size limit on the connections, since closing one ends the calls on it.
>
> These items apply whenever the proxy intercepts TLS, under either choice:
> - pass the `anthropic-beta` header unchanged in the setup component's requests to `api.anthropic.com`;
> - keep the `Authorization` header out of proxy logs;
> - keep `api.anthropic.com` under interception, and include the organization that owns the tunnel in the Tenant Restrictions list.

Delete the last bullet if your organization doesn't use Tenant Restrictions, a network-level access control.